**Reading old code that starts Claude's reply for it**

Hana inherits a 2024 integration and finds that some requests end with the opening words of an answer rather than a question. This is mid-response prompting, or pre-filling: the developer supplies the start of the reply and the model continues it. A reference answer in the evaluation set of the July 2024 Claude Cookbook guide "Retrieval augmented generation" described how each API handled it.

With the Messages API, a partial response was continued when the last message had the assistant role. With the Text Completions API, whose prompts used `\n\nHuman:` and `\n\nAssistant:` turns, the response could be pre-filled directly in the prompt string. Hana can therefore look for a trailing assistant-role message or partial text inside the prompt. The description was written for older Claude 3-era models, so she should verify support before relying on it with another model.